**Q: MCP annotation priority: is 0 the top rank, as in "P0"?**

No, it runs the other way. In the Model Context Protocol (MCP) 2026-07-28 schema, `priority` is an optional number in the `Annotations` type, the hints a client can use to inform how objects are used or displayed. It describes how important the data is for operating the server. A value of 1 means "most important" and indicates that the data is effectively required. A value of 0 means "least important" and indicates that the data is entirely optional.

```json
{ "priority": 1 }
```

This example marks data as effectively required. Setting `priority` to 0 on your most critical data would tell the client that it is entirely optional.